HTTP 404 from Claude Models on Google Cloud (Anthropic managed) in Claude Desktop on 3P calls for checking identifiers and model access. The service is the Claude API, operated by Anthropic and billed through Google Cloud. Confirm that the Google Cloud project ID, the Claude workspace ID, and the model ID are all right. Then confirm that the organization actually has access to the model being requested.